An analyst at a regional retail chain keeps rearranging her AI helpers and rewording their instructions, and the answers about store performance still disappoint her. She asks where someone who used such helpers intensively found the biggest gain.

Kenta Yamamoto of primeNumber offers one answer from his own experience. He went all in on Claude Code sub-agents for 30 days, and by his account the real unlock was not the agent itself. It was the data layer feeding it, meaning the data that the agent draws on. Yamamoto is primeNumber's Chief Innovation Officer and Co-Founder, an engineer by background who, as a business lead, has no time to write code. His finding suggests the analyst look at what data reaches her agents. He covers it in the Code with Claude session "Code less, query more with sub-agents and data," presented in Japanese.